An enrollment link is what a company on Amazon Bedrock sends to each end customer (one of its own customers) when Anthropic has said that those customers apply to Anthropic directly for zero data retention (ZDR) on Claude. After sending it, the company checks for approval instead of checking eligibility itself, because these end customers are eligible only after Anthropic approves them. In general, a company told that its end customers apply directly follows the process called "Let end customers apply for zero data retention".